A product with little screen space, such as a notification panel, may need only a line or two from the model. With Claude Sonnet 5.6 or another current Claude model, responses are engaging, a quality that fits applications built around rich, human-like interaction but may exceed what such a panel can show. The fix is to state the desired length in the prompt and guide the model toward it. That technique is prompt engineering.